# Code review: enabling Claude Code Remote Control from a repository file

**The change.** A pull request adds this to the project's checked-in `.claude/settings.json`:

```json
{
  "remoteControlAtStartup": true
}
```

The description says the goal is for everyone's terminal sessions to auto-connect to Remote Control, the Claude Code feature that lets claude.ai/code and the Claude mobile app continue a session running on a local machine, and for teammates to see each other's sessions.

**Comment 1: the line has no effect here.** Claude Code ignores `true` for this key in project settings and in local settings (`.claude/settings.local.json`). A committed file cannot switch Remote Control on for everyone who opens the repository. A `false` in those files is honored: it turns auto-connect off for that repository, even when managed settings say `true`.

**Comment 2: for one developer, use user settings.** The same JSON in `~/.claude/settings.json` turns auto-connect on for terminal sessions, unless a higher-precedence source sets `false`.

**Comment 3: for the whole organization, ask an administrator.** A `true` in an MDM policy or managed settings file that Claude Code applies turns auto-connect on even for developers who chose `off`. A `true` placed only in server-managed settings is gentler: anyone who chose `off` stays off, and those who haven't chosen `on` or `off` are asked first. That behavior requires Claude Code v2.1.339 or later. On Team and Enterprise plans, an Owner must also have enabled the Remote Control toggle in Claude Code admin settings.

**Comment 4: teammates won't see each other's sessions.** Auto-connect signs in with each developer's own claude.ai account, so a session appears only in that person's Claude apps and grants no one else access.

**Verdict.** Remove the line from the project file.